# Annotated log: two 400s from the same batch job

A nightly job sends `"thinking": {"type": "disabled"}` to two different Claude models on the Claude API. Both calls fail with a 400 `invalid_request_error`, the type that errors about turning off thinking carry. The messages call for opposite responses.

**Entry 1**

```text
To turn thinking off on this model, send "thinking": {"type": "between_tools"} instead of {"type": "disabled"}. The model does not think before responding. The short updates it writes between tool calls come back as thinking blocks.
```

This one comes from Claude Sonnet 5.5. Thinking can be turned off there, but under another name. Resend with `{"type": "between_tools"}` and keep effort at `high` or lower.

**Entry 2**

```text
"thinking.type.disabled" is not supported for this model. Use "thinking.type.adaptive" and to minimize thinking, set "output_config.effort" to "low".
```

The model behind this entry always thinks. Copying the first fix would not help: `"between_tools"` produces the same message with that name in place of `disabled`. Two routes remain. One is to omit `thinking` and reduce effort, and the other is to move the job to a model that can turn thinking off.

**Wording to watch for in later entries**

After the first fix, a message may still say "thinking is disabled" even though the request no longer contains the word `disabled`. The phrase applies to `"between_tools"` requests as well. Where a message suggests that you "enable thinking", it means adaptive thinking, which takes either `{"type": "adaptive"}` as the `thinking` value or no `thinking` field at all.